**My chat app re-uploads the whole conversation to Claude on every turn. Can the server just remember it?**

For a short time, yes. The Claude Messages API has a beta feature called message threads. A message thread keeps the conversation on the server, so each later request carries only the new messages. You don't call a different endpoint: you add one request field, `thread`, to the ordinary `POST /v1/messages`, and you get back the usual message. The first request includes this field:

```json
"thread": {"type": "create"}
```

Later requests use `"type": "continue"` and point to the previous response's `id`. Every request in the thread needs the beta header `message-threads-2026-08-12`. Storage is brief and best-effort, so keep your own copy of the conversation too.